`/oc-status`, a skill in the litigation-legal plugin of Anthropic's claude-for-legal repository, tells Claude not to generate content it does not have. When drafting a status email to outside counsel, it draws on the matter's `matter.md` file, which holds context such as current posture and open questions. If that file is thin, the email is kept short and asks broad status questions instead of specific ones invented from nothing.